Starting a workspace's spans flowing to a telemetry destination and stopping them can be the same Claude API call. If the destination uses an `include` workspace list, putting a workspace on that list begins sending its spans there. If the destination uses an `exclude` list, putting the workspace on it ends the sending. Both results come from the beta endpoint Add a Telemetry Destination Workspace, `POST /v1/organizations/telemetry_destinations/{destination_id}/workspaces/{workspace_id}`.